Claude Managed Agents ties inference location to the agent. An `inference_geo` value in the agent's model configuration pins the geography that serves model requests for all sessions running that agent, and a session can override the pin when it is created. An agent with no pin follows the workspace's default inference geo, applied on each request.